Channel Chat is part of the AI-powered Chat offered by Otter, the AI Meeting Assistant. It gives a team a place to hold targeted discussions about a specific topic, and the participants in those discussions include both human colleagues and AI. Anthropic's case study on Otter presents Chat, and Channel Chat within it, as features that improve collaboration and keep communication focused.